A short question gets a very fast start from the Claude API, and the developer looks for the cache diagnostics verdict on whether this request diverged from the previous one. The verdict may be missing, since the comparison can still be running at the moment the response is serialized. Such a turn should be skipped as inconclusive, with the following turn checked instead. In the response, this state is a `diagnostics` object whose `cache_miss_reason` is `null`, detected in the Anthropic Python SDK like this:

```python
if response.diagnostics is not None and response.diagnostics.cache_miss_reason is None:
    print("Comparison still pending.")
```